A platform architect lets each team write approval rules for its own folder. He then notices that the docs team requires one person where the root rules require two, and he wants a few rules that stay in force everywhere.

In Claude Approvals the nearest policy file decides, and it can ask for less than the root `.claude/approvals.yml`. Above it, rules marked `nested: inherit` still count, so he marks the rule that must survive:

```yaml
- purpose: "A change in a .claude folder takes two people."
  paths: ["**/.claude/**"]
  nested: inherit
  verdict: { claude: comments, seats: 2 }
```

The default for `nested` is `overwrite`. A parent policy file can also bypass the nearer one with `nested: bypass`. Inherited root rules count only when the root file enforces: while it observes, none of them count under a directory's enforcing file.